**Rolling out a launch design skill in Claude: questions and answers**

A skill is a process saved as steps that Claude follows when you type `/` and the skill's name. These answers use the example skill `launch-design-process`, built from a finished launch design in a brand project (a Claude project holding brand files and instructions).

**How do I know the skill works?**
Test it once. Start a new chat in the project, name the same launch the skill came from, and type `/launch-design-process`. Then compare the two designs.

**What is the skill meant to do when it runs?**
It lays out the artboards you request, following the brand guidelines. Approved quotes, numbers and product lines appear word for word, each with a citation of where it came from. The corrections you gave on the first launch design are applied, and Claude lists any wording that is its own.

**What do I do when a different launch comes up?**
Open a new chat in the project, say which launch you mean, and type `/launch-design-process`. Claude can carry the same process over to it.

**Who can I give the skill to?**
On Team and Enterprise plans you can share it with specific people, unless skill sharing is off for your organization. Publishing it to the whole organization is also possible there if your admin allows it.

**Does a teammate have to do anything first?**
Yes. Each person you share the skill with turns it on before their first use.